**Fast mode compared with adjusting thinking**

Fast mode is the Claude Platform option to use when you want the same Claude response written sooner. It addresses a different need from adjusting thinking, the reasoning Claude does before it answers. Thinking adjustments suit cases such as shallow answers to hard questions, excess reasoning cost on routine requests, or wanting to see how an answer was reached. Fast mode suits the case where the response is fine and only its speed should change.